Every few minutes, Ngozi's coding assistant pauses and asks her to approve the next step. She is a machine learning engineer and would like to step away, but she also wants some way to know the result actually works.

Anthropic's Claude Code, Level 2 workshop teaches a step it describes as "Tests first, then hand it off." The order is fixed. Participants first have Claude Code write failing tests from the project's spec, the document that splits the goal into pieces with acceptance criteria. Then they have Claude Code build until those tests pass, with fewer stops for approval along the way. For Ngozi, the passing tests give the build a finish line, and the reduced approvals let the work continue without her answering each prompt.